The ShipBob connector for Claude includes six order tools, all beginning with the prefix `orders-`. Two stand alone: `orders-get-shipping-method` and `orders-get-store-order-json-by-orderid`. The other four come in pairs. The logs pair is `orders-get-logs-by-orderid-shipmentid` and `orders-get-logs-by-shipmentid`, and the timeline pair is `orders-get-timeline-by-orderid-shipmentid` and `orders-get-timeline-by-shipmentid`. ShipBob builds and maintains the connector, which gives Claude live access to a merchant's orders and shipments.